`CLAUDE_CODE_REMOTE` is an environment variable that a Claude Code cloud session's VM carries with the value `true`. It is never `true` locally. A script called by a SessionStart hook can test it to limit dependency installs to cloud sessions:

```bash
if [ "$CLAUDE_CODE_REMOTE" != "true" ]; then
  exit 0
fi
```

Placed at the top, this check makes the script exit on your laptop before it installs anything.